**asset-comps: Research phase outputs**

At the end of its Research phase, the asset-comps skill in Anthropic's anthropics/life-sciences repository tells Claude to read the research files and consolidate them into `waypoints/findings.json`, whose schema is in `waypoint-schemas.md`, carrying every quote, source and anomaly across. PDFs that subagents listed are handled following Download_Safety. If Level 1 or Level 2 competitor coverage is short of its target and the budget allows, Claude runs targeted searches. It then checkpoints with the user before proceeding to Phase 3.